**Q: Our close involves a pile of invoices and statements that vendors send us. My understanding is that Anthropic's Month-End Closer template doesn't trust those files and keeps most of the agent away from them. Have I got that right?**

Yes. The Month-End Closer managed-agent template in anthropics/financial-services treats supporting invoices and vendor statements as untrusted, and it uses three-tier isolation to contain them. The tiers are `ledger-reader`, then `rollforward` / Orchestrator, then `poster`. Of the three, `ledger-reader` alone touches the untrusted documents. The `rollforward` / Orchestrator tier, which has the read-only internal-gl connector, does not touch them, and neither does `poster`, the tier that holds the `Write` and `Edit` tools.